**Q: How do I state a conclusion about one specific flagged message in a review case, using the beta Compliance API on the Claude platform?**

Use a `BetaComplianceReviewVerdictParam`, the object that holds your conclusion on one message of a review case. A case has `transcripts`, and each `BetaComplianceReviewTranscript` is one flagged message. The verdict points to its message through `item_id`, a string that is the `item_id` of one of the case's `transcripts`. Its `determination` field is your conclusion, either `"violation"` or `"no_violation"`. In this example, the `item_id` value is a placeholder:

```json
{
  "determination": "no_violation",
  "item_id": "<item_id of one of the case's transcripts>"
}
```